**Front matter of `contact-center/android`**

The `contact-center/android` skill, which covers the Zoom Contact Center SDK for Android in the partner-built Zoom plugin (anthropics/knowledge-work-plugins), is marked as not user-invocable. Its front matter, the metadata block at the top of SKILL.md, declares this setting along with seven trigger phrases:

```yaml
user-invocable: false
triggers:
  - "contact center android"
  - "zcc android"
  - "zoomccinterface android"
  - "zoomccchatservice"
  - "zoomccvideoservice"
  - "releasezoomccservice"
  - "android rejoin"
```